**Q: Claude Managed Agents API reference: what endpoints are in it?**

Three groups: Agents, Sessions, and Environments. All three APIs are in beta.

- **Agents** defines reusable, versioned agent configurations (`POST /v1/agents`, `GET /v1/agents`).
- **Sessions** runs stateful agent sessions in managed cloud sandboxes (`POST /v1/sessions`, `GET /v1/sessions/{id}/events/stream`).
- **Environments** configures the sandbox templates for those sessions (`POST /v1/environments`, `GET /v1/environments`).

On the first-party Claude API, requests to these endpoints can be up to 32 MB, and a larger one returns a 413 `request_too_large` error. The SDKs expose sessions under a beta path, as in the Python SDK's `client.beta.sessions.list()`, which you can loop over to walk through every session.